**Q: I haven't decided between Zoom's Meeting SDK and its Video SDK. Should I just start with `build-zoom-video-sdk-app` and figure it out there?**

No, the skill itself points you elsewhere first. In the Zoom plugin from Anthropic's knowledge-work-plugins repository, `build-zoom-video-sdk-app` describes itself as background reference for fully custom video-session products, meaning custom video experiences powered by Zoom's infrastructure. When the boundary between the Meeting SDK and the Video SDK is still unclear, it says to prefer the `plan-zoom-product` skill first. Run `plan-zoom-product` while the choice is open, and use `build-zoom-video-sdk-app` once you know you are building a custom video-session product.